**True or false: which Claude setups count as Zero Data Retention?**

*"A workspace with a customer-managed key and Anthropic Human Review turned off is on EFS."*
False if it uses Anthropic-managed storage. That combination is Enterprise Data Controls, a feature set for EFS-eligible workspaces that stay on Anthropic-managed storage instead of adopting Enterprise Frontier Safeguards (EFS, in beta). It offers a customer-managed key (CMEK) and, on Claude Platform, the option to turn off Anthropic Human Review. Anthropic continues to store the Sealed Safety Data (encrypted prompts, responses and model reasoning), so the setup is neither EFS nor Zero Data Retention (ZDR).

*"EFS can't work without my own bucket."*
True. EFS requires a Safety data bucket in your own cloud account, chosen under **Sealed Safety Data storage** on the workspace's Data retention page in the Claude Console. This arrangement is called customer-owned storage.

*"Models that require 30-day data retention default to my storage."*
False. Their default is the **Anthropic managed** card in the Claude Console, for workspaces whose storage Anthropic runs.

*"Legacy ZDR has no safeguards."*
False. It has real-time safeguards; what it lacks is automated safety monitoring, the systems that look for misuse patterns across many requests.

*"Under Legacy ZDR nothing is ever stored."*
False. Anthropic doesn't store prompts or responses once the API response is returned, except where needed to comply with law or combat misuse.

*"On EFS I must remember to disable Anthropic Human Review."*
False. Human Review, in which a small, specialized Anthropic team can review what automated safety monitoring finds, is always off with EFS.